Consider a coding assistant whose `make_file` tool takes a long parameter, deployed once against the Claude API and once on Microsoft Foundry. Both deployments can receive that parameter in fragments as Claude generates it, using the Messages API with any model. The trade-off is that the fragments skip JSON validation, and a `max_tokens` stop reason can cut the parameter off midway. What both platforms provide here is fine-grained tool streaming.